Two colleagues at an insurance firm share a Terraform repository. Yuki, from IT, wants to define who may do what across the company's Claude setup. Omar, a developer, only wants to define a few agents. They ask whether they need the same kind of key.

They don't, because the Anthropic Terraform provider ties the credential to the resource. RBAC (role-based access control), plugin marketplaces, and Claude Tag need an Enterprise Admin API key that has that feature's scopes. For her access rules, Yuki needs an Enterprise Admin API key with the RBAC scopes.

Omar's agents are Claude Managed Agents resources, a group that also includes environments and vaults. These need an API key or profile for the workspace. To keep both credentials in one configuration, they can add a second `provider "anthropic"` block with an `alias`.